**Q: A friend told me every new Claude API account comes with a few dollars of free usage. Is that still how it works?**

That isn't how it works. New Claude API accounts come without free credits, and the API offers neither a free tier nor a trial that you can start on your own. There are three ways to begin. You can purchase credits on the Billing page of the Claude Console at `platform.claude.com/spending/billing`, starting from $5 USD. Subscribers to a Claude Max, Ultra, or Team plan can claim the monthly API credits that their plan includes. Organizations evaluating the API for enterprise use can ask Anthropic's sales team about a trial at claude.com/contact-sales.